Claude Code is Anthropic's agentic coding tool. Anthropic describes it as a tool that understands a codebase, edits files and runs commands, and says it helps developers ship faster. The word "agentic" separates this class of tool from basic code completion: in Anthropic's article "How to scale agentic coding across your engineering organization," agentic coding tools are those that understand broader context and handle multi-step tasks.